Code that reaches Claude through `InvokeModel` or `Converse` is talking to Amazon Bedrock's `bedrock-runtime` endpoint, and that setup goes by the name Claude on Amazon Bedrock. To send Messages API requests instead, in the same shape that the Claude API uses, point the code at the other endpoint, `bedrock-mantle`. That second setup is named Claude in Amazon Bedrock.